**The Claude Enterprise usage reports are labeled "legacy" now. Does that mean I have to migrate, and will I need new credentials?**

Legacy here doesn't mean unsupported. The four Claude Enterprise Analytics API report endpoints under `/v1/organizations/analytics/` (`usage_report`, `cost_report`, `user_usage_report` and `user_cost_report`) remain supported, so a Claude Enterprise organization can keep calling them.

If you choose to move to the Usage and Cost Analytics API, whose endpoints are `/analytics/usage` and `/analytics/cost`, your existing key carries over. That API is in beta, and it adds exactly one header to each request:

```
anthropic-beta: analytics-usage-cost-2026-08-24
```

Some parameters and the response shape do change, so the code around the call needs updating even though the key doesn't.